# Decision guide: which Get Compliance Settings request to send

Get Compliance Settings retrieves an organization's Compliance Settings through `GET /v1/organizations/compliance_settings`. It is listed among the beta organization endpoints of the Claude API reference. Two questions decide the form of your request.

## Where do you call it?

For the Claude API at `api.anthropic.com`, authenticate with an API key in the `Authorization` header:

```bash
curl https://api.anthropic.com/v1/organizations/compliance_settings \
    -H 'anthropic-version: 2026-10-21' \
    -H "Authorization: Bearer $ANTHROPIC_API_KEY"
```

For Claude Platform on AWS, the path is unchanged, but the host includes your AWS region and the request is signed with SigV4 using AWS credentials. It also carries a session token header and a workspace ID header:

```bash
curl https://aws-external-anthropic.$AWS_REGION.api.aws/v1/organizations/compliance_settings \
    -H 'anthropic-version: 2026-10-21' \
    --aws-sigv4 "aws:amz:$AWS_REGION:aws-external-anthropic" \
    --user "$AWS_ACCESS_KEY_ID:$AWS_SECRET_ACCESS_KEY" \
    -H "x-amz-security-token: $AWS_SESSION_TOKEN" \
    -H "anthropic-workspace-id: $ANTHROPIC_AWS_WORKSPACE_ID"
```

## Do you need the Access Transparency status?

If you only want the `state` field, which shows whether the Compliance API is enabled, no beta header is needed.

If you also want to know whether Access Transparency is on for the organization, send `anthropic-beta: efs-2026-10-01`. The response then includes `access_transparency`, provided that Access Transparency is available to the organization. Without the header, or without that availability, the field is left out. It is a `BetaAccessTransparency` object whose `type` is `"enabled"` or `"disabled"`, and it is read-only, so Compliance Settings reports the status and does not let you set it through this field.